A consultant is copying a client's Notion handbook into fresh pages through the API. Some items arrive with empty payloads where the original showed a button, and some link previews cannot be recreated.

Both cases are documented in the notion-api skill of Anthropic's claude-tag-plugins repository. The `link_preview` block has the payload `{url}`, but it is read-only and cannot be created via the API. The `unsupported` block, with the payload `{}`, is a read-only placeholder that appears when the API can't represent a block type, such as some templates, buttons and AI blocks.

Her copying script should check each block's `type` and skip these two when it builds the `children` array for `PATCH /blocks/{id}/children`. For a link preview she can still read `url`, whereas the placeholder's payload gives her nothing to carry over.